To separate a failed scrape from a brand that runs no active Meta ads, the QuickDesign skill relies on a browser check after `quickdesign spy add` reports `ad_count: 0`. Visible ads point to a partial failure: the Spy Brands row is right but its ads are missing, and Claude is told to report this as a known follow-up because a `quickdesign spy refresh-ads` retry command doesn't exist yet. Seeing nothing means the zero is accurate and work can move on. The page to open is the Meta Ad Library at `https://www.facebook.com/ads/library/?active_status=active&view_all_page_id=<page_id>`.